Smart Embed is the iframe-based runtime among the four in the Zoom plugin's Contact Center web reference. According to that reference, part of a partner-built Claude plugin, the lifecycle has four steps: load the Smart Embed iframe, listen for `message` events from the iframe, respond to init, search and control requests, and map engagement and contact data to CRM or app entities.